Researchers who need dimensionality reduction, batch correction or differential accessibility testing on single-cell ATAC-seq data, abbreviated scATAC-seq, can find a stepwise workflow in Anthropic's knowledge-work-plugins repository on GitHub. All three tasks are handled there with PeakVI, a model available through the scvi-tools Python library. The workflow belongs to the Bio-Research plugin, a package for life science researchers, and sits among the references of that plugin's scvi-tools skill under the file name `atac_peakvi.md`.